`anchor_convergence.png`, a figure in the `sim_finalize` prompt of the Clinical Trial Forecast skill (anthropics/life-sciences), shows the independent ways of arriving at the true effect, such as phase-2 translation, class/reference-class readthrough or a mechanism-based construction. They appear as horizontal point-and-interval bars on the effect scale, with the simulation's median marked and the convergence corridor shaded. If only one construction exists, the figure instead puts the phase 2 point estimate, the shrunk estimate, the attenuated true-effect distribution and the design assumption on the same axis.